Over plain HTTP, pointing a Claude Managed Agents vault at an MCP server that agents call as themselves takes one request with this JSON body:

```json
{"display_name": "Tickets", "auth": {"type": "wag", "mcp_server_url": "https://mcp.example.com/mcp", "scope": "tickets:read"}}
```

Send it with `anthropic-version: 2026-10-21`, `anthropic-beta: managed-agents-2026-04-01` and `content-type: application/json`. For authentication, `Authorization: Bearer $(ant auth print-credentials --access-token)` is one option, and other supported credentials fit that header too. The target is a POST to `https://api.anthropic.com/v1/vaults/{vault_id}/credentials`, which creates the `wag` credential for workload authorization grants, a by-request Claude API beta.